Claude in Microsoft Foundry supports fast mode for Claude Fable 5.2 on deployments hosted on Anthropic, through a dedicated model ID. Requests go to a `claude-fable-5-2-fast` deployment and omit `speed`. Claude Models on Google Cloud handles it with a request setting instead, in both the Anthropic managed and Google managed offerings:

```text
speed: "fast"
```

Google Cloud sets the prices for the Google managed offering.